Months ago Dmitri, a backend contractor, exported a key in his terminal and forgot about it. On a client-managed machine, Claude Code now refuses to start and prints:

```text
Administrator policy requires a Cloud gateway sign-in on this machine, but this session is configured with an API key from ANTHROPIC_API_KEY, which a gateway machine does not accept.

To continue: unset ANTHROPIC_API_KEY (or run in a shell without it), then run claude and sign in with /login.
```

The client's policy requires the Claude apps gateway sign-in. From v2.1.284, this startup message names the credential the session is configured with, where it's set, and the step that removes it, so Dmitri follows its closing instructions:

```bash
unset ANTHROPIC_API_KEY
claude
```

He then signs in with `/login`. Running `claude` in a shell that lacks the variable works as well.